**Handling what a tested MCP server sends**

Escaping, sandboxing and bounding are the three treatments applied to content that arrives from a server during a testing session in MCP Inspector v2. A further limit covers OAuth: requests whose direction the server can influence are prevented from going to cloud metadata services. Both measures follow from one rule in the Inspector's threat model, which classifies a server under test as untrusted input.